One sentence can be enough to disclose AI help on a Model Context Protocol (MCP) contribution. If an agent did most of the writing on a pull request (PR), a contributor can state "This PR was written primarily by Claude Code." If AI only helped with learning the code, a fuller wording such as "I consulted ChatGPT to understand the codebase but the solution was fully authored manually by myself." describes that narrower role. Both wordings are the example disclosures offered in the MCP AI Contribution Policy.